**Q: I have a colorful filled icon set that I love. I was going to use icon-only buttons throughout my Claude MCP App. Any problem?**

Yes, on both counts. For icons inside an MCP App, the interactive interface that Claude shows within a conversation, the guidance is to use monochromatic, outlined icons, and to match them to the host's icon color tokens, which are the color values that the Claude client provides. A multicolor filled set doesn't fit that style.

The icon-only plan is also a concern. Icons are meant to support understanding, not to be essential to it, so a user should still be able to work out what a control does without decoding its picture.